A wealth adviser reads a broker's note after a manufacturer reports its quarter. The note gives a forecast for next year, but he cannot tell whether it went up or down, because last quarter's forecast appears nowhere on the page.

Reports that follow the earnings-analysis skill are meant to answer his question directly. The skill is part of the earnings-reviewer agent plugin in Anthropic's GitHub repository anthropics/financial-services, and updated estimates are one of its critical requirements for an earnings update. It tells Claude to do three things: update forward estimates based on the quarter's results, show old versus new estimates clearly, and explain what changed and why. With both the earlier and the revised numbers visible, the adviser can see the direction and size of each revision, and the explanation tells him the reason for it.